The `skills` array of `agents.create()` is where a Managed Agents agent on Claude Platform is linked to a custom skill. The array only points at the skill. The skill and its versions are managed separately, through the Skills API under `/v1/skills`, and the array entry names the skill by its Skills API ID. In this Python SDK call, `skill_abc123` is that ID:

```python
agent = client.beta.agents.create(
    name="Financial Agent",
    model="claude-opus-5-6",
    system="You are a financial analysis agent.",
    skills=[
        {"type": "custom", "skill_id": "skill_abc123", "version": "latest"},
    ]
)
```